**Thinking blocks carry reasoning from one request to the next**

Thinking blocks (`thinking` and `redacted_thinking`) hold the reasoning Claude did before a tool call in the Claude API. In a tool loop, your code returns them inside the assistant message along with the tool result. If that message goes back unchanged, Claude continues from its earlier reasoning. If every thinking block has been removed, the reasoning is lost, and this is so even when the API returns no error. The rule covers the models that support thinking with tool use, such as `claude-opus-5-6` and `claude-sonnet-5-6`.